**Two jobs, two network settings**

One Claude Managed Agents job reads from a single documentation site whose address is known before the run. Another must follow leads to hosts that nobody can name ahead of time. The first belongs in an environment with `limited` networking that allows just what it needs, which is the preferred arrangement. Only the second justifies `unrestricted`. In both cases the environment config should spell out its `networking` choice, so that the outcome never rests on the API default.